**Where do I get the AWS setup file for Enterprise Frontier Safeguards storage? A colleague will be the one running it.**

For customer-owned storage on Amazon S3, the Enterprise Frontier Safeguards (beta) option that keeps Sealed Safety Data in your own bucket, look in the Claude Console. Open the **Connect storage** dialog, enter your bucket's details, and stop at the **Create in AWS** step. It gives you the setup file and the commands that run it, with your values already filled in.

Save both right away, since the Console stops showing them after **Test setup** passes. Send the file and commands to your colleague, wait until they tell you they've finished in AWS, and then click **Test setup** yourself.